**I'm new to this. Which Anthropic-specific headers go on a request that lists memory stores on Amazon Bedrock, and what values should I put in them?**

Two such headers are accepted by the beta List Memory Stores (Amazon Bedrock) endpoint, `GET /anthropic/v1/memory_stores`, and both are marked optional. `anthropic-version` is a string. `anthropic-beta` is an array of `AnthropicBeta` values.

Anthropic's example request sends both, with these values:

```bash
-H 'anthropic-version: 2026-10-21' \
-H 'anthropic-beta: managed-agents-2026-04-01'
```

These headers are separate from authentication. The example handles that with AWS SigV4 signing plus an `x-amz-security-token` header that carries the session token.